**I'm new to this and just want something to paste into a terminal. What's the curl command for reading one RBAC Role from the Claude API, and where does my key go?**

Set `RBAC_ROLE_ID` to the role's ID and `ANTHROPIC_API_KEY` to your API key, then run:

```bash
curl https://api.anthropic.com/v1/organizations/rbac_roles/$RBAC_ROLE_ID \
    -H 'anthropic-version: 2026-10-21' \
    -H "Authorization: Bearer $ANTHROPIC_API_KEY"
```

The key travels in the `Authorization` header as a Bearer token, meaning the word `Bearer`, a space, and then the key. The `anthropic-version` header is optional for this call. The command uses the beta Get RBAC Role endpoint, and like the rest of the RBAC Roles API it is available to Claude Enterprise organizations only.